**I never know how to phrase these things. What would I type to get the analyzing-financial-statements skill working on my numbers?**

Plain language works, judging by the three example requests in the SKILL.md of the analyzing-financial-statements skill in Anthropic's claude-cookbooks repository:

- "Calculate key financial ratios for this company based on the attached financial statements"
- "What's the P/E ratio if the stock price is $50 and annual earnings are $2.50 per share?"
- "Analyze the liquidity position using the balance sheet data"

The first is a broad request built on attached statements. The second asks for one ratio, price to earnings, from a stock price and annual earnings per share typed into the question. The third narrows the analysis to liquidity and points to the balance sheet data.